**Q: Designing the storage layer behind an OTLP endpoint for Claude API traces. Is delivery exactly-once, or do I code defensively?**

Code defensively, in both directions. The Claude API delivers OpenTelemetry spans to a destination (your OTLP endpoint plus its credentials) under two rules.

The first rule is at least once: a span you already stored can show up again. Identify a repeat by the combination of trace ID and span ID, and discard it.

The second rule is best effort: a span can be lost before it reaches you, and the API has no way to send that span again. Your pipeline therefore shouldn't wait for a missing span or assume that every trace arrives complete.